Before a model sees any raw security data on Kai's autonomous defense platform, deterministic algorithms ingest, cleanse, deduplicate, validate, and chunk it. Only afterward does Claude take over, analyzing inconsistent findings and drawing insights from unstructured data, with each task sent to whichever of the Claude Sonnet and Opus models suits it best. The deterministic layer in front is called the harness, and it sits at the core of Kai's architecture.